**The advisor tool in a shared `tools` array (Python)**

The advisor tool (beta, Claude Messages API) composes with server-side tools such as web search and with client-side tools that you define. All of them go into one array:

```python
tools = [
    {"type": "web_search_20250305", "name": "web_search", "max_uses": 5},
    {"type": "advisor_20260301", "name": "advisor", "model": "claude-opus-5-6"},
    {
        "name": "run_bash",
        "description": "Run a bash command",
        "input_schema": {
            "type": "object",
            "properties": {"command": {"type": "string"}},
        },
    },
]
```

Within a single turn the executor model can use all three, and the plan from the advisor model (`claude-opus-5-6` here) can inform which tool it reaches for next.